A developer sends messages to Claude through Claude Platform on AWS, opens AWS CloudTrail, and finds no record of them. With default settings, that is the expected result. Usage and cost report, user profile, model, skill, file and batch operations are absent for the same reason as inference. Recording any of them takes explicit logging configuration and adds to your CloudTrail charges, because CloudTrail classifies all of these operations as Data events.